Two gaps, identical for three models, affect where a developer can balance thoroughness and token cost on a cloud platform. The gaps are Microsoft Foundry (hosted on Azure) and the Messages API on Amazon Bedrock; the models are Claude Sonnet 4.6, Claude Opus 4.6 and Claude Opus 4.5. Managed Agents on Amazon Bedrock, the Amazon Bedrock (bedrock-runtime) Messages API and all remaining cloud lists do include the trio. These lists describe support for the effort parameter.